Scheduled deployments in Claude Managed Agents come with a run history, and they can be paused. Deployments are also one of the resource types that the `ant apply` command creates and updates from files in a repository, alongside agents, environments, skills, memory stores and vaults. That command belongs to the `ant` CLI for the Claude API and requires version 1.30.0 or later.